**Q: My app has folders literally named `[user-id]`. I believe srt reads that as plain text rather than a character set. Is that right, and does the rest of the pattern still work?**

Yes on both counts. In Anthropic Sandbox Runtime (srt), brackets that spell no valid set are treated as the literal text they are, on every platform. That happens when a range runs backwards, as in `[user-id]` or `backup[2024-01-15]`, or when the brackets are empty, as in `list[].ts`. The remainder of the entry stays a pattern, so `app/**/[user-id]/*.env` still expands its `**` and `*`. When brackets do form a set, everything between them is a member, wildcards included: `[*]` matches an actual `*` in a name.